Kwame maintains a typed client library for his company's platform. A teammate proposes that the client throw an error whenever a customer record lists an approval category outside a fixed set. Kwame wants to know what these categories are and whether the set is stable.

They are programs in the beta User Profiles API of the Claude API. A program is a set of capabilities or exemptions that Anthropic approves for the entity a user profile represents, and the `BetaUserProfilePrograms` object gives the profile's standing in each one. The Cyber Verification Program and Enterprise Frontier Safeguards are programs in which a profile can have standing.

The set is open: Anthropic may add programs, and callers should ignore a key they do not recognize. Kwame rejects the proposal and has the client read the keys it knows and skip the rest.